**What `strict` mode returns when a credit token can't be redeemed**

`strict` is one of two redemption modes in fallback credit (beta), which lets a Claude Platform developer retry a refused request on another model without paying to cache the conversation twice. In `strict`, a token that fails a check produces a 400 error and no charge. If redemption itself is unavailable, the response is a 529 error. The other mode, `best_effort`, treats these two situations alike: the retry is served and billed at the normal price.